An inventory job at a Claude Enterprise organization may list plugins successfully yet find `description`, `display_name`, `components`, `release_notes`, and `manifest_version` set to `null`, with the remaining fields intact. That pattern is how Plugins API reads and lists normally behave when the organization's customer-managed encryption key, which encrypts those five version fields, is unavailable.